**Priority Tier requests on `/usage` and on `/cost`**

Priority Tier traffic covered by a commitment looks different on the two endpoints of Claude Platform's beta Usage and Cost Analytics API. `GET /v1/organizations/analytics/usage` lists it with `service_tier: "priority"`. `GET /v1/organizations/analytics/cost` adds zero token cost for it to both `amount` and `list_amount`, because the commitment pays for those tokens. The commitment fee itself is billed separately and isn't part of this data. Web search on the same requests is billed at the standard rate.